**Wrapping the memory store API in our own internal client. Full list of operations on the store resource, and which ones are irreversible?**

A memory store in Claude Managed Agents (beta) is the container that carries an agent's information across sessions, and it supports six operations: `create`, `retrieve`, `update`, `list`, `archive` and `delete`.

Two of them can't be reversed. `archive` is one-way: the store becomes read-only, new sessions can't attach it, and no unarchive exists. `delete` is permanent and removes all of the store's memories and versions along with it.

One default to carry into your wrapper is that `list` omits archived stores unless `include_archived` is `true`. Individual memories and memory versions have separate calls, found in Python under `client.beta.memory_stores.memories` and `client.beta.memory_stores.memory_versions`.